`default_installation_preference` is the body parameter of the Update Plugin Marketplace endpoint (`POST /v1/organizations/plugin_marketplaces/{marketplace_id}`) in the Claude API's Plugins API, which serves Claude Enterprise organizations only. Its type is `BetaPluginInstallationPreference`, and it takes one of four values: `required`, `auto_install`, `available` or `not_available`. After a marketplace has this default, the value can be changed to another one, but it cannot be removed.

```json
{
  "default_installation_preference": "available"
}
```